"Strict per attempt" names the default scoring rule that `/claude-api hillclimb` applies when the eval runner for a Claude-powered app retries failed cases. Under this rule, a case whose pass came only on a retry is scored as a fail. The rule is a default and not a fixed policy: the developer who owns the app may decide that retried passes should be treated another way.